A consultant advising a publishing house notices that the CEO speaks warmly about AI but keeps turning to other urgent matters. He needs a fair way to rate how much backing leadership really gives. The executive commitment dimension of the readiness matrix in Anthropic's Enterprise AI Transformation Guide describes three levels. At "Building foundation" (1-2), AI is viewed as an IT project. At "Growing capability" (3-4), the CEO is interested but has competing priorities. At "Transformation ready" (5-6), the CEO champions AI and there is a multi-year commitment. The publisher's CEO matches the middle description, so the consultant records a 3 or a 4. Reaching the top level takes active championing and a commitment spanning several years. The score joins seven other dimensions in the readiness total.